# Code review: a `prompt.submit` hook in a Claude Code mod

The JavaScript hook below was submitted for a Claude Code mod. It's meant to trim prompts and refuse very long ones. In a mod hook, `e` is the event and `next` hands it to later handlers and finally to Claude Code.

```javascript
on('prompt.submit', async ($, e, next) => {
  const result = await next({ ...e, text: e.text.trim() })
  if (e.text.length > 5000) return { drop: 'Prompt is too long' }
  return result
})
```

**1. The drop comes too late.** By the time the length check runs, `next` has already let the prompt through. Returning `drop` now doesn't stop it; the hook fails with a message containing `a drop after its next() was answered`. The check belongs before `next`.

**2. Commands get rewritten.** Changing a `/command`'s arguments is the job of a `command.run` hook, which returns `next({ ...e, args: newArgs })`. A `prompt.submit` hook that rewrites `text` should skip commands, detected by `e.command` being set. That field requires Claude Code v2.1.299 or later.

**3. Failure lets the prompt through.** In the revised version, if the hook throws or times out before it calls `next`, Claude Code skips it and the prompt is sent. If long prompts must be stopped even then, add a `.catch` handler.

Revised:

```javascript
on('prompt.submit', async ($, e, next) => {
  if (e.text.length > 5000) return { drop: 'Prompt is too long' }
  if (e.command) return next(e)
  return next({ ...e, text: e.text.trim() })
})
```

Now an oversized prompt returns to the input box with `Prompt dropped by a hook:` and the reason.